You may not want a Claude cloud session to follow a connected folder to its new name or place. Declining leaves the session without that folder, and access returns once you connect it again yourself. Restarting Claude Desktop can also bring the question back, which gives you another chance to accept. On macOS 14 or later, the button in the renamed-folder prompt that declines this way is **Not now**.